**We have zero data retention for Claude Code. My understanding is that we can still move Claude Design projects into Claude, but ZDR won't apply to artifacts. Have I got that right?**

Yes, on both points. Anthropic's changelog entry from December 1, 2026 says organizations with zero data retention (ZDR) for Claude Code can move Claude Design projects once an Owner turns on artifacts. It also warns that ZDR doesn't cover artifacts, and Claude Design now lives inside Claude as an artifact type. The move has a deadline, since the standalone Claude Design site at claude.ai/design closes on December 14, 2026.